Halfway through making a Claude-powered receipt categorizer cheaper, a developer has to close the session, and a teammate will pick the work up next week. What stops the new session from assuming that accuracy is the number to push up?

The `/claude-api hillclimb` workflow, a loop of editing a Claude app and rerunning a fixed eval, writes the agreed goal into its state file, `_state.json`. For a cost goal the entries look like this:

```json
"approve_each_round": false,
"goal": {"target": "cost_usd", "direction": "lower", "hold": ["accuracy"]}
```

Here the target is `cost_usd`, the direction is down, and accuracy is held instead of improved. With this on record, a resumed session doesn't silently revert to climbing the score. A cost goal also requires `cost_usd` to appear in the same file's `perf_fields`.